**Q: I'm new to the Anthropic Terraform provider. When I list my agents, can I see whether the write tool is switched on and what permissions it runs under?**

Yes. The `anthropic_beta_agents` data source returns agents in a list called `items`, and the `write` tool's configuration sits at `items.tools.agent_toolset_20260401.configs.write`. Two attributes are exposed there. The first, `enabled`, is a Boolean, which covers the on-or-off part of your question. The second, `permission_policy`, is the permission policy for tool execution, and it is a nested object with the attributes `always_allow`, `always_ask` and `auto`.

Both `enabled` and `permission_policy` are read-only, so you read them from the data source and do not set them in it. The provider is in public beta, and breaking changes may require updates to your configuration.